Which problems should go into a trial of a new model? When the candidate is Claude Fable 5, the hardest unsolved ones belong on the list, since that is where teams have seen the best outcomes. Problems once too complex, long-running, or ambiguous for earlier models are ones it takes on. A trial built purely from easier workloads will find Claude Fable 5 dependable on them, yet it tends to understate how much the model can do.